**Where Claude can control the screen: macOS or Windows**

Someone on Windows who wants Claude to click and type in apps should look to computer use in the Desktop app, which covers Windows as well as macOS. Someone working from a Mac terminal has another route, provided the Mac is on macOS 14 or newer and the Claude Code session is an interactive one. That route is computer use in the Claude Code CLI. It is in public beta for Team and Enterprise plans and available for Pro, Max, and Ultra.